A trade journalist covering security software wants a number that explains why one vendor picked its AI model, and she needs to know exactly what the number measures and who reported it.

The figure for Vanta comes from the company's own evaluations, as reported by Iccha Sethi, its VP of Engineering, in Vanta's Claude case study. "We ran eval tests and comparisons of Claude versus other models, and it outperformed them by approximately 15% for the test remediation use case focused on generating Terraform outputs," Sethi said. Test remediation means producing fixes for failed compliance tests, and the Terraform outputs are generated code. The figure is approximate and applies to that use case. The case study says this advantage in code generation made Claude the clear choice for Vanta's compliance remediation needs.